**The follow-up request after an interrupted progress update**

An interrupted progress update is the `thinking` block that can end a Claude API response (beta, supported models such as Claude Opus 5.5) that stopped on `max_tokens`, `model_context_window_exceeded` or `stop_sequence` shortly after a tool call or result. Continuing takes two steps:

1. Return the assistant message with no changes.
2. Append a `user` message holding one `tool_result` for every `tool_use` block in that assistant message.